Nothing is exempt from the context window while Claude is requesting a tool or reading its result with thinking enabled on the Claude API, and whatever Claude outputs in those two turns is billed as output tokens. Relief comes only at the following `user` turn, and only for earlier thinking tokens. The models that get it are Opus models before Claude Opus 4.5, Sonnet models before Claude Sonnet 4.6, and Haiku models through Claude Haiku 4.5, known as models that strip previous thinking blocks.